**Decision guide: which credential and header for a raw HTTP call to the Claude API**

A request sent to the Claude API without an SDK, for example through `curl`, has to carry its own authentication. The right choice follows from what credential you hold and where the request runs.

| Situation | Credential | How it is used |
|---|---|---|
| You are logged in through the `ant` CLI, Claude Platform's command-line tool | Access token from `ant auth login` | `Authorization: Bearer <token>` |
| You hold an API key | API key | `x-api-key` header |
| The call runs in CI (continuous integration) | Workload Identity Federation | Used in place of `ant auth login` credentials |

**You have run `ant auth login`.** Reuse that login. It works for `curl` and for other HTTP clients, and its access token travels as a bearer token in the `Authorization` header.

**You are wondering whether `x-api-key` accepts the login token.** That header is reserved for API keys. An access token from the CLI login is a different kind of credential and does not go there.

**You are moving a script into a CI pipeline.** Change the authentication method when you do so. Workload Identity Federation is the method to use for Claude API calls in CI, even if the script was first written on a laptop against an `ant auth login` session.

As an example, a developer who tries a Messages API request by hand sends the login token under `Authorization`. When that same request becomes a CI job, the job authenticates through Workload Identity Federation.